Even after sufficient brainstorming with Claude, a user likely still has open ambiguities about the task. One way to draw them out is to have Claude ask the questions, steered by context the user gives about the problem. A sample request reads, "Interview me one question at a time about anything ambiguous, prioritize questions where my answer would change the architecture." The author of "A field guide to Claude Fable 5" (July 6, 2026) lists this among the pre-implementation patterns, under the name "interviews."